A math lesson plan built with the Learning Commons Knowledge Graph connected has to name the standard that comes before the one being taught; omitting it is a critical failure according to the `k12-lesson-plan-creation` skill in anthropics/k12-teacher-skills. One prerequisite is wanted, the primary one, quoted word for word in the plan's LEARNING GOAL section. Claude obtains it by looking backward from the target standard's identifier with `find_standards_progression_from_standard(caseIdentifierUUID, direction="backward")`.